For months, Henrik's scheduled job edited files and ran commands without any approval settings. It runs with `DISABLE_TELEMETRY` set. After he updated Claude Code, the same job began reporting denied tool calls.

The version explains the change. Before Claude Code v2.1.302, `claude -p` and Agent SDK runs could start in auto mode, where a classifier model reviews calls, if they didn't fetch feature flags. That happened, for example, on a third-party provider or with `DISABLE_TELEMETRY`. In v2.1.302 or later, runs with no permission mode set start in Manual mode (`default`), and calls needing approval are denied unless an allow rule, hook, `canUseTool` callback, or `--permission-prompt-tool` approves them.

To get classifier review back, Henrik asks for it explicitly by passing `--permission-mode auto` to `claude -p`, provided auto mode is available to the session. He could instead list the calls with `--allowedTools`.